**Planning ahead for fresh ID tokens**

An app that will later need an up-to-date ID token, say to confirm that someone's access is still in place, has to prepare during the sign-in with Claude (in beta). Later ID tokens come from a token request whose `grant_type` is `refresh_token`, and they contain a reduced set of claims. That request needs the `refresh_token` value, returned with its remaining seconds in `refresh_token_expires_in`. Neither field is in the response unless the sign-in included `offline_access`.